A surveillance officer at a regulated financial institution learns that staff now work in Claude Enterprise. Her stopgap is asking them to save important chats into a shared folder, which leaves gaps and gives her no systematic way to spot risk.

Shield is aimed at institutions like hers. It uses the Claude Compliance API, which gives security and compliance platforms access to Claude activity, to capture Claude Enterprise chats, files, projects, and artifacts into compliant long-term storage. The stored material is surveilled with behavioral analytics and risk detection based on NLP (natural language processing). The result is an examination-ready recordkeeping and eDiscovery layer for Claude usage.

She starts by asking the Primary Owner to enable the Compliance API at Organization settings > API, a step reserved for that role. After an access key is created under Keys, the Shield setup guide covers the rest.